An engineering manager, Wen, wants developers to get a confirmation step, or a refusal, when they try to move a session onto certain models. So far she has relied on reminders in team chat.

Claude Code has PreModelSwitch hooks for this. A user or an organization configures them, and they run before a requested model switch applies. A hook can block the switch or ask the user to confirm it.

Wen should know the gap when the hooks come from a managed plugin. If that plugin or its hooks fail to load, people can still switch models. The plugin's PreModelSwitch hooks don't run, so a switch that one of them would have blocked can go ahead. Other PreModelSwitch hooks that did load still run and can still block it. Running `/plugin` and opening the **Errors** tab shows what failed to load.